# A Conversation About Effort, Thinking and When to Pay for Claude Fable 5.2

**Mara:** Our coding agent on Claude Opus 5.6 fails some of the harder refactoring evals. I wanted to give it a bigger `budget_tokens` value.

**Ilan:** Opus 5.6 won't accept that. Setting `thinking.type` to "enabled" with `budget_tokens` is extended thinking, a manual mode for earlier models. It is deprecated on Claude Opus 4.6 and Sonnet 4.6, and the models after those don't take it.

**Mara:** So what controls reasoning now?

**Ilan:** Adaptive thinking. The model chooses how much to think, and the effort parameter steers that choice. It is always on for Opus 5.6, Sonnet 5.6 and Fable 5.2. Haiku 5.5 supports adaptive thinking too, but isn't listed as always on.

**Mara:** We never set effort.

**Ilan:** Then you got `medium`, the Claude API default for Opus 5.6, Sonnet 5.6 and Haiku 5.5. Only Fable 5.2 defaults to `high`. Set a higher level explicitly and rerun the evals.

**Mara:** Was Opus 5.6 the wrong place to begin?

**Ilan:** No. It is the suggested starting point for most workloads, and it is built for long-running agentic coding and knowledge work.

**Mara:** And if higher effort isn't enough?

**Ilan:** That is one of the cases `claude-fable-5-2` is meant for, along with demanding reasoning and long-horizon agentic work. It costs $8 per million input tokens and $40 per million output tokens, twice the $4 and $20 of Opus 5.6. Both are rated Moderate for comparative latency.

**Mara:** Any catch?

**Ilan:** One check applies to both models. An organization that uses zero data retention should read the data retention requirements before choosing either.